**Our writing assistant sometimes gets asked to simulate dice rolls or plot word counts. Would enabling code execution change how it handles poems and chit-chat?**

Those requests are still answered without code. With the code execution tool in a Claude API request, a supported model such as `claude-opus-5-6` replies directly to creative, conversational and factual requests, as well as simple translations. The sandbox comes into play when a task benefits from computation or file handling: data analysis, file parsing, visualization, algorithm execution or simulation. In your app, simulating ten thousand dice rolls and plotting word counts fall on the code side, while drafting a poem, chatting about a plot idea or translating a short line fall on the direct side. Claude makes that call per request, so one tool configuration can serve both.